Someone installing SPIRE for the first time in order to reach the Claude API has one more service to deploy after SPIRE Server and Agent. It does not ship in a default install, it runs separately alongside SPIRE Server, and it needs a publicly reachable HTTPS endpoint. Anthropic's Workload Identity Federation depends on it in `discovery` mode, where Anthropic reads the issuer's OIDC discovery document. That extra service is the SPIRE OIDC Discovery Provider.